"Can we turn this on next week?" asked Marguerite, who runs procurement for a publishing group. A colleague at another company had mentioned getting Anthropic's arrangement that combines zero data retention with misuse detection, and she assumed it was open to everyone at once.

That arrangement is Enterprise Frontier Safeguards (EFS), and Anthropic says it is rolling out to eligible customers in phases. Two conditions sit in that statement. The customer has to be eligible, and availability arrives in stages, so one company having EFS does not mean another company has it at the same moment. Marguerite could not plan on a fixed start date from her colleague's experience. For more information about her own organization's situation, Anthropic points customers to their account team.